**Which artifact actions a routine performs without asking**

Public artifacts, first publishes and deletes continue to require asking during a routine run in Claude Code. Outside those exceptions, two actions go ahead with no question when the user can edit the artifact: saving data to it and republishing its page. Version 2.1.275 made this change, and it covers both scheduled routine runs and those started with Run now.